# Code review: argument handling in an MCP Inspector load script

The change under review adds an MCP Inspector CLI load test for a `lookup` tool.

```bash
mcp-inspector --cli <server> --method tools/call --tool-name lookup \
  --tool-arg id=user-{{seq}} --tool-arg page={{rand:1-50}} \
  --tool-arg zip=10001 --tool-arg greeting='Hi {{name}}' \
  --load --load-args-file args.ndjson --load-requests 1000
```

```json
{"region":"eu"}
{"region":"us","zip":"94103","trace":"{{uuid}}"}
```

**`page`: approved.** The tool declares `page` as an integer. A value made of exactly one numeric placeholder (a double-brace token filled in per call) goes out as a number, so the tool gets an integer from 1 to 50.

**`id`: approved.** In `user-{{seq}}` the placeholder sits inside other text, which produces a string, distinct for each call.

**`zip`: the type is fine, the value is not constant.** With no placeholder in it, this `--tool-arg` is typed by the tool's `inputSchema`, just as in a single `tools/call`, and the string-typed property receives `"10001"`. The second row of `args.ndjson` also sets `zip`, though. Rows are merged over `--tool-arg` and `--tool-args-json` values and win on shared keys, so calls taking that row send `"94103"`.

**`greeting`: no change needed.** `{{name}}` is not an Inspector placeholder. Unrecognised double-brace text is sent as written.

**`args.ndjson`: one note.** Calls use the rows one after another and cycle, so these two rows alternate; add `--load-args-random` for random picks. The `{{uuid}}` in row two is substituted, since args-file rows accept placeholders just like `--tool-arg`, `--tool-args-json` and a scenario step's `args` and `uri`.

**Reuse warning.** Placeholders work only in a `--load` run, so this argument list can't be copied into a single call and still vary.